**Question:** I'm reconciling costs. If a linked customer pays for a request through our app, which columns on the Claude Console User profiles page move? And is the spend figure net of our credits?

**Answer:** With Claude Platform OAuth linked billing (beta), a request that the customer pays for increases **Requests** and **Tokens**. It adds nothing to **Your spend**.

**Your spend** is strictly your own cost for that profile's requests, and it isn't net of credits: the amount is shown before Anthropic applies any. You also can't read the customer's side from this page, which displays neither what the customer paid nor the customer's rates.